On a platform with no persistent disk, the Claude Managed Agents × CopilotKit finance assistant server can take its environment ID, agent ID and integer agent version from environment variables. The values can be copied from the startup output or from `claude-lock.json`. If the lockfile is present the variables do not count, and a partial set causes an error at boot, so all three go together: `ANTHROPIC_ENVIRONMENT_ID`, `ANTHROPIC_AGENT_ID` and `ANTHROPIC_AGENT_VERSION`.